**Script arguments, a Foundry address and recurring tasks**

Karim supports an engineering consultancy that runs Claude Desktop on Azure AI Foundry. He keeps a small wrapper whose only job is to pass options to the credential script. He also needs to set the Foundry address and control whether scheduled tasks are available.

Claude Desktop v2.110.0 (2026-09-15) added a managed configuration key for each of these. `inferenceCredentialHelperArgs` is a string array of helper script arguments, so his options can move there from the wrapper. `inferenceFoundryBaseUrl` is a string for the Azure AI Foundry base URL. `scheduledTasksEnabled` is a boolean that allows scheduled tasks.

These MDM names apply to plist or registry deployment. The equivalent JSON for local-file or bootstrap remote configuration, with type placeholders, is:

```json
{
  "inference": {
    "credential": {
      "args": ["<string>"]
    },
    "baseUrl": "<string>"
  },
  "workspace": {
    "scheduledTasksEnabled": "<boolean>"
  }
}
```

`baseUrl` sits directly under `inference`, while `args` sits under `inference.credential`.